**Where can I see the numbers a workspace gets from the organization when nobody has customized them?**

Those are inherited values, and the Rate Limits API (Admin API credentials required) gives you two routes. You can query the organization list endpoint, which shows the organization-level limits. Or you can call the workspace list endpoint with `include_inherited=true`, since by default it lists only the workspace's overrides. In Python:

```python
import anthropic

client = anthropic.Anthropic()

for entry in client.organization.workspaces.rate_limits.list(
    "wrkspc_01JwQvzr7rXLA5AGx3HKfFUJ",
    include_inherited=True,
):
    for limit in entry.limits:
        if limit.source.type == "organization":
            print(entry.group.type, limit.type, limit.value)
```

A `source` type of `organization` marks an inherited value, and `workspace` marks a stored override. The workspace route shows both kinds in a single request.